Reviewing an agent's conversations on Claude Platform, a developer might notice a pattern: small tool calls, one after another, in chains that recur often. If such a chain could be executed together as one batch, each separate `tool_use` and `tool_result` roundtrip is avoidable. That pattern is the cue to look at programmatic tool calling, where Claude emits one script covering the chain and Anthropic's code execution sandbox runs it.